Demonstrating Proof of Possession (DPoP) is a requirement that may need to be disabled on an Okta service app set up for Claude API Workload Identity Federation. This applies to an example `client_credentials` request like the Python one below, where `build_signed_client_assertion()` stands for code that builds the RFC 7523 JWT signed with the app's private key. The production setup should still meet the organization's security requirements.

```python
import os
import httpx2

response = httpx2.post(
    f"{os.environ['OKTA_ISSUER']}/v1/token",
    data={
        "grant_type": "client_credentials",
        "scope": "anthropic.access",
        "client_assertion_type": "urn:ietf:params:oauth:client-assertion-type:jwt-bearer",
        "client_assertion": build_signed_client_assertion(),
    },
)
```